At a research institute's help desk, Priya gets a ticket from an analyst: a reply has shown no text for seven minutes, yet the app has not given up. The institute runs Claude Desktop on third-party (3P) through its own LLM gateway, and Priya wants to tell the analyst how long the wait can last.

The answer depends on keep-alive pings, which are SSE `ping` events or `:` comment lines that the gateway sends on a streaming response. While they keep arriving, sessions wait at least about five minutes for model output, then the number of seconds in `inferenceStreamIdleTimeoutSec` on top of that. At the default of 300, the total is at least about ten minutes. The key is for the gateway provider only and exists since version 1.44121.1. On the Code tab, 16 minutes of silence ends the session.